A tabletop game studio runs a storytelling agent whose campaigns last for weeks, and it wants earlier sessions boiled down into a summary. A developer adds `clear_thinking_20251015` to the request, guessing it is one of the summarizing options.

It isn't. On the Claude API, `clear_tool_uses_20250919` and `clear_thinking_20251015` are the strategy types of context editing, a beta feature (`context-management-2025-06-27`) configured in `context_management.edits`. The first clears old tool results and the second clears thinking blocks. Both prune, so cleared content is removed and nothing replaces it. Neither one is a compaction type.

Summarizing is the job of compaction, a separate feature with its own identifiers: the type `compact_20260112` and the beta `compact-2026-01-12`. For campaign recaps, the studio needs that pair. The context editing strategies remain useful for dropping stale dice-roll results or old thinking blocks.